Setup in a Windows Custom UI app on the Zoom Meeting SDK happens in two phases. The app's own window and the Custom UI manager are made while the client is still connecting, and the video elements wait until the client is in the meeting. As shown in the Custom UI example of the partner-built Zoom plugin (Anthropic's knowledge-work-plugins repository), the two triggers are the statuses `MEETING_STATUS_CONNECTING` and `MEETING_STATUS_INMEETING`, both delivered through `onMeetingStatusChanged`.